**Q: Claude API compaction seems to come in two forms. Which do I pick?**

Compaction is the server-side edit that summarizes a long conversation and continues from the summary. It has a token-threshold form and an on-demand form. Where the platform you use offers on-demand compaction, Anthropic's documentation prefers it to the token-threshold form.

That preference is conditional on availability, so check Anthropic's Compaction page for current status and supported platforms before building on the on-demand form. Whichever form you use, compaction pays only in sessions long enough to need it: it took roughly a third off the bill on the long run Anthropic measured and saved nothing on the short one.